A paralegal receives an AI-drafted review of a campaign and has two questions: whom to chase for evidence, and whether the legal rules it cites can be trusted. The output of the marketing-claims-review skill, from the product-legal plugin in Anthropic's claude-for-legal repository, addresses both.

A "Substantiation needed before ship" table lists each claim, the type of data needed and who should supply it: PM, data team or engineering. A citation check then warns that any FTC rules, NAD decisions, state UDAP statutes, sector regulations or platform policies cited were generated by an AI model and not verified against a primary source. Before relying on one to clear or reject copy, she should verify its accuracy and current effective date in a legal research tool such as Westlaw or CourtListener. Citations tagged `verify` carry higher fabrication risk and should be checked first.